**Briefing: Money Forward's Reported Results With Claude Code**

**Company.** Money Forward, founded in 2012, ranks among Japan's largest cloud-based financial software companies. More than 17 million individuals and 400,000 businesses use its personal finance, accounting, payroll and invoicing products. Anthropic's case study says the company aims to become Japan's leading back-office AI company as it moves from digital transformation to AI transformation.

**Deployment.** Claude Code went organization-wide in July, followed in August by a training workshop held with Anthropic. The public channel from the original trial was kept as the official Claude Code channel, and it became more active than any other AI-related channel in the company.

**Reported figures.**
- Adoption passed 80% of engineers, and daily use passed 70%.
- The code acceptance rate was above 90%, which the case study reads as engineers trusting the output enough to integrate it without extensive review.
- Engineers saved 7 hours per week each on average. This number comes from an internal survey of early adopters.
- Implementing an API endpoint in the Public API Initiative fell from 2 days to 5 hours, a change the case study calls a 70% reduction. Roughly 80% of that implementation code was generated by Claude Code, while developers planned architecture, reviewed output and made the judgment calls.

**Single-engineer project.** Staff Software Engineer Tamai Ayumi built the whole Money Forward Cloud MCP Server alone in 3 months. Tamai said that Claude Code implemented the plans and reviewed code, and added, "I couldn't have done it without Claude Code."